**Q: My first page is done, and now I'd love a big revenue trend on one of the later slides. How does the fsi-strip-profile skill set that up?**

For slides after the first page, the fsi-strip-profile skill (investment-banking plugin, Anthropic's anthropics/financial-services repository) gives a PptxGenJS line chart example that fills the width of a 4:3 slide. It sits at `x: 0.3, y: 1.2, w: 9.4, h: 5.5`, in inches. The type is `pptx.charts.LINE`, with `showValue: true` and `lineSmooth: true`, 11pt labels and a 14pt bold title. The figures below are the example's sample data.

```javascript
slide.addChart(pptx.charts.LINE, [{
  name: 'Revenue ($B)',
  labels: ['FY21', 'FY22', 'FY23', 'FY24', 'FY25E'],
  values: [44.5, 46.7, 48.5, 51.4, 54.2]
}], {
  x: 0.3, y: 1.2, w: 9.4, h: 5.5,
  chartColors: ['FF6B35'], showValue: true, lineSmooth: true,
  dataLabelFontSize: 11, catAxisLabelFontSize: 11, valAxisLabelFontSize: 11,
  title: 'Revenue Trend & Forecast', titleFontSize: 14, titleBold: true
});
```